An IT administrator is about to give Claude access to his company's issue tracker and wiki in shared channels. He assumes it will work through each employee's own claude.ai link to those tools, or through an MCP server, and he wonders whether anything else needs installing.

The Claude Tag **Jira & Confluence** connector works differently. It calls the Jira and Confluence HTTP APIs, and it is neither an MCP server nor a member's personal claude.ai connector. He should pair it with plugins that cover Jira and Confluence, so that Claude knows how to call the API. Those plugins are added on Claude Tag's **Skills and plugins** tab, at `https://claude.ai/admin-settings/claude-tag?access=plugins`. With the connector on in a channel, Claude can read and search Confluence pages and read, comment on, and update Jira issues there.